Claude's role in Anthropic's government cybersecurity use case has three steps. It scans mission codebases for exploitable flaws, ranks the findings by how risky they are, and proposes fixes. The patches are not left to Claude alone, since the agency's security team approves every one. Anthropic describes the use case as built for government cybersecurity teams.